During a code review, Sofia notices that a junior colleague's Flutter video app rebuilds the list of people in a call in three separate places: once on entering the call, once when someone arrives, and once when someone leaves. The three versions differ slightly.

The partner-built Zoom plugin in Anthropic's knowledge-work-plugins repository addresses this in its Flutter guidance for the Zoom Video SDK: "Keep one code path for participant list refresh to avoid state drift." State drift here means the app's record of participants gradually falling out of step, which several differing refresh routines invite.

Sofia asks for a single refresh routine. The app should use it when it fetches the current users on session join, and again in the `onUserJoin` and `onUserLeave` handlers, where the plugin says to refresh the participant list and rerender.